Halfway through a Microsoft configuration form, Aisha hits fields asking for an identifier and a reply address for Claude. She manages accounts for a software studio and has started drafting a ticket to ask Support for the values.

The ticket is unnecessary. For single sign-on (SSO) between Claude and Microsoft Entra ID, the Entity ID, the Reply URL (also called the ACS URL), and the SCIM provisioning credentials come from the WorkOS setup flow inside Claude's Identity and access settings. Contacting Support is not how they are obtained.

The location depends on the organization type:

- Team and Enterprise plans: claude.ai/admin-settings/identity
- Console organizations: platform.claude.com/settings/identity

Aisha's studio uses a Console organization with a parent organization, so she opens the second address, starts the SSO setup flow, and leaves it open beside the Entra Admin Center to copy values across.